To cap how long a single wait may go on while an async tool call is running on the Claude Messages API, put a whole number of seconds on the wait tool's entry in `tools`. The smallest accepted value is `1` and the largest is `86400`. The cap describes one wait, and you're free to leave it out. The property that carries it is `max_wait_seconds`:

```json
{ "type": "wait_20261101", "name": "wait", "max_wait_seconds": 86400 }
```